To learn what Claude already knows about you, ask it during a chat to list everything about you that you did not mention in that conversation. Have it label where each item came from, whether its memory, your standing instructions, or somewhere else, and have it tell you if memory is switched off. The labels show which items come from Claude's memory, the feature that brings Claude's notes into later chats.